**Q: I know the author of this MCP server personally and I've read their code. Am I covered?**

Not fully. A local Model Context Protocol (MCP) server brings its full dependency tree with it, fetched at install time, so you are running more than your friend's code. The author can be completely honest while one of the packages in that tree has been compromised in a supply chain attack.

The server runs as an ordinary process under your user account, with your environment variables, your files and outbound network access, so a compromised dependency is dangerous on your machine. Containment decides how much that would cost you: running the server in a container, sandbox or VM is how you enforce reduced privileges.